When an approval needs a name, Claude should ask who is approving and should not copy the name from the account. When a record passes from one skill to another, the user should see a summary of a saved record and no block of raw YAML. Memory blocks belong in the place where the plant keeps its memory. These three instructions appear in the `custom-connector` skill of Anthropic's Claude for Manufacturing plugin, which points to `../../shared/replies.md` for them.